The Checkatrade plugin lets Claude walk a user through booking a Checkatrade Express job, the fixed-price option offered for common, straightforward work such as boiler servicing. Claude guides the booking from start to finish. It collects the user's details, gathers the time slots that suit the user, and hands off to secure payment.